The `tres-erp-rule-suggestions` skill in the TRES Finance plugin for Claude Code closes chart of accounts gaps through the user. Claude lists each missing account with a recommended account type and asks the user to create them manually in their ERP, for example NetSuite. The user then refreshes the chart of accounts in Tres, and Claude picks up the new accounts by re-running this query through the tres-finance MCP server:

```graphql
query {
  integrationAccount(isDeleted: false, limit: 500) {
    totalCount
    results { name value type }
  }
}
```